`CLAUDE_CODE_NEW_INIT` changes how the `/init` command works in Claude Code. When this environment variable is set to `1`, `/init` runs an interactive setup flow. The flow first asks which files to generate, with CLAUDE.md, skills, and hooks among the choices. Only after that question does it explore the codebase and write the files.

```bash
export CLAUDE_CODE_NEW_INIT="1"
claude
```